The success criteria for Task 1 (Company Research) of the initiating-coverage skill, an equity-research skill in Anthropic's financial-services GitHub repository, set requirements for length, structure and content. The document must meet a 6,000-8,000 word target, and the word count is to be verified. All 9 required sections must be present at their target word counts. The writing has to provide substantive analysis rather than just description, use specific examples and quantitative data, and cite all sources properly.